**Granting a Claude Tag channel a github.com repository**

Claude Tag channel access to a github.com repository, for sessions in a Claude Code self-hosted environment (in public beta on Team and Enterprise plans), takes three steps:

1. Install the Claude GitHub App on the GitHub organization or account that owns the repository, and include the repository in the installation.
2. Have an Owner of your Claude organization who also owns the GitHub organization link it to your Claude organization.
3. Have an Owner, or someone with the Claude Tag Admin permission, grant the repository to the channel.

Then start a new thread in the channel and name the repository in your first message.